The output of the `call-list` skill in Anthropic's Small Business plugin comes in order: the ranked call list with talk tracks, then proposed calendar blocks for confirmation, then follow-up drafts with a question about which to send. Alongside this chat summary, never replacing it, the skill renders a CALL SHEET artifact in the house style from `../../shared/artifact-style.md`. Its print-friendly rows, one per lead, hold the call goal, two or three short talking points and a blank outcome line. Being a work sheet rather than a dashboard, it has no stat tiles or charts.